**Five specialties by the end of 2026**

By the end of 2026, screening that began in cardiology is planned to reach primary care, vascular, GI (gastrointestinal), rheumatology and neurology. The screening uses Claude to identify patients who are candidates for intervention. The plan belongs to the University of Texas System and its partner Qualified Health, a healthcare AI platform, as reported in Anthropic's customer case study on the two organizations.